**Q: If npm is in the middle of updating Claude Code when I open a background session, does it fail right away or hang on for a bit?**

From v2.1.257, on an npm installation, Claude Code waits for the reinstall and retries by itself when it can't run its binary to start the background service. The wait is up to ten seconds, extended to as much as two minutes while an npm install of Claude Code is visibly still running on the machine. The longer limit covers another Claude Code process downloading an update. If the install takes longer, the failure names the update:

```text
Claude Code is being updated by npm on this machine (still not runnable after 2 min, EACCES) — try again when the update finishes
```